A restaurant group's operations manager keeps supplier notes that an ordering agent should consult but never alter. Her developer, Dmitri, needs to know which of the agent's note-keeping abilities only look and which make changes.

In Claude Managed Agents on Amazon Bedrock (beta), these abilities are the seven tools of the `memory_toolset_20261030` toolset, which work on the memory stores attached to a session. Three of them read: `memory_list`, `memory_read` and `memory_search`. Four of them write: `memory_write`, `memory_str_replace`, `memory_append` and `memory_delete`.

Dmitri turns off the four writing tools in the `tools` entry he sends to `POST /anthropic/v1/agents`:

```json
{
  "type": "memory_toolset_20261030",
  "configs": [
    {"name": "memory_write", "enabled": false},
    {"name": "memory_str_replace", "enabled": false},
    {"name": "memory_append", "enabled": false},
    {"name": "memory_delete", "enabled": false}
  ]
}
```

The three reading tools stay enabled by default. They are offered only when the session has a `memory_store` resource.